**Our support team wants Claude in Slack to triage tickets, and our engineers want it for something else entirely. Is there a way to group the tools and instructions for each job so I'm not juggling loose settings?**

Yes, Claude Tag calls that grouping a bundle. A bundle is a named set of the things Claude uses for one kind of work, and support triage is a typical example. It can hold connectors (services Claude reaches with a credential of its own), repositories, allowed domains, plugins (packages of skills for a tool or process), and instructions. For your case, an Owner or a Claude Tag admin could create one bundle for support triage and a second for the engineering work, then choose where each applies in Slack.